**Troubleshooting: fields are missing or empty on a Claude API user profile**

*Applies to:* the beta `BetaUserProfile` object, such as the one returned by `POST /v1/user_profiles`. In most of these cases the cause is the `anthropic-beta` header on the request.

**`enforcement_status` is not in the response.** This field (`unrestricted`, `pending`, `restricted` or `banned`, which Anthropic computes from open enforcement actions and any identity check under review) is left out under `user-profiles-2026-09-04` and every earlier user-profiles beta header.

**`programs` is missing, and `trust_grants` appears.** The `programs` object gives the profile's standing in each Anthropic program: `cyber` for the Cyber Verification Program and `efs` for Enterprise Frontier Safeguards. It is present when the request sends no user-profiles beta header. The `user-profiles-2026-09-04` and earlier headers serve `trust_grants` in its place.

**`external_user_details` is missing.** The request is using a legacy header, `user-profiles-2026-03-24` or `user-profiles-2026-08-18`. Both return the platform's `reference_id` as a top-level `external_id`. The `user-profiles-2026-08-18` header also returns `onboarded_at` as `external_user_onboarded_at`.

**`external_user_details` is there, but its fields are `null`.** This is not a header problem. All seven fields (`account_status`, `country`, `email_hash`, `entity_type`, `name_hash`, `onboarded_at`, `reference_id`) are always present in the object and remain `null` until the platform supplies them. They are the platform's own statements, which Anthropic does not verify.

**`policy_attestations` is `{}` although one was recorded.** Reading attestations needs the `platform-efs-attestation-2026-11-05` beta header. Without it, the map can be `{}` whatever the profile holds. With it, entries are keyed by attestation key, for example `efs_edc_20261119`, and each value tells how the platform established the attestation: `list` (with an `eligibility_list_id`), `policy`, or `unspecified` when it was recorded without saying how.